**Error lists two `display` values, but I know `"updates"` exists**

*I want my agent's notes between tool calls to show up. The Claude API says only two values are valid. Was `"updates"` removed?*

```text
thinking.{type}.display: Input should be 'summarized', 'omitted'
```

It exists, but it is in beta. Progress updates with `display` set to `"updates"` require the `thinking-display-updates-2026-08-18` beta on the request, and without it you get this 400 `invalid_request_error`. The same message appears when the `display` value is unknown, so look for a typo as well.

Either add the beta or fall back to one of the listed values, `"summarized"` or `"omitted"`. Only some models write these notes. On those that do, the notes arrive as thinking blocks, which are empty by default.